Tomás runs a small bakery and wants help rewriting his menu descriptions and answering a few supplier emails. A friend mentioned paying $100 a month for Claude Max, and Tomás assumes he can't try Claude without spending that much.

He can start without paying. Anyone in a supported location can use the free version of Claude: he goes to claude.ai and signs up with an email address. The condition is location, since the free version is available only where Claude is supported. If he later finds himself working with Claude frequently and needing more usage, the paid individual plans, Pro, Max and Ultra, exist for that, though Anthropic offers no standard discounted pricing on them.